**Predicting from the schema which fields may not trickle in**

Reading a schema reveals which values might reach a streaming client in a single delivery. A `tags` list of strings or a `scores` list of numbers can come complete, with no item-by-item arrival. A category string limited by `enum` can too, and so can any string with `const`, `format`, or `pattern`. This applies to streamed JSON outputs, the Claude structured outputs feature requested through `output_config.format`.